`email_domain`, a field in the `match` block of a Claude apps gateway policy, takes exactly one bare domain, such as `example.com`. Before validating it at boot, the gateway trims the value and removes a single leading `@`. If what remains still includes an `@`, whitespace, or a comma, the gateway stops with an error naming the field. A value of `@example.com` therefore passes, while a full email address or a comma-separated pair of domains does not. The gateway has refused such values since v2.1.232.

```yaml
match: { email_domain: example.com }
```